Before an experimental feature or a new model capability becomes part of the standard Claude API, developers can reach it by adding a beta header to their requests. Charging Claude usage to a customer's linked Claude organization is at that stage now. The feature is named Linked billing, and it's part of Claude Platform OAuth. Requests that include its `billing_policy` field must carry the beta header `user-profiles-billing-2026-10-01`.